A URL policy for Claude's beta browser toolset has no boolean result. The function receives a `BetaURLContext` and the `navigate` URL, returns nothing, and signals a refusal by throwing. You pass it to your driver's constructor as `urlPolicy` in the TypeScript SDK or `url_policy` in the Python SDK, and without one the SDK checks no URL. The thing to throw is `ToolError`, exported by `@anthropic-ai/sdk/helpers/beta/toolsets` (Python: `anthropic.tools`). `isAllowed` here is your own check.

```typescript
function urlPolicy(ctx: BetaURLContext, url: string): void {
  if (!isAllowed(url)) {
    throw new ToolError(`blocked: ${url} is not on an allowed host`);
  }
}
```